**Comparison: five checks behind the Code Modernization plugin's results**

The Code Modernization plugin for Claude Code aims to show that modernized code behaves like the legacy code. Its README describes several checks, each aimed at a different doubt.

| Doubt | Check |
| --- | --- |
| Is a rule real? | A business rule card states one behavior as Given / When / Then, with file and line, so a person can check it. |
| Was the analysis misled? | Verification agents re-derive every rule and finding from the cited code. |
| Can the tests fail? | A canary, a deliberate one-line break in the new code, must make them fail. |
| Do old and new agree? | With a build toolchain, both run side by side. |
| Was the baseline taken safely? | It comes from a local run or a test environment the user named. |

Rules are ranked by consequence. P0 marks one whose error would defeat the system's purpose or be costly or irreversible, and the others are P1 or P2.

Side-by-side execution is the strongest proof, but the toolchain is optional. Without one, the plugin falls back to recorded-output tests and says so. Python 3.8 or newer, also optional, is used for the proof.

Since analyzed code counts as untrusted input, the legacy build and tests run only where a command needs their behavior, in a scratch copy when possible, and agents list planted instructions without following them. Production or third-party services, new accounts and real data stay off limits unless the approved plan names them. Tokens in recorded responses are replaced before saving, and commands stop any servers they started.